A freelance web designer adds a help button to a hotel's website. On the staging site he clicks it and no window appears. He has no idea whether to look at the configuration or the code.

The Contact Center Web preflight runbook in the partner-built Zoom plugin, from Anthropic's knowledge-work-plugins repository, has a fast decision tree for Zoom Contact Center failures. For a UI that does not open, it points to an invalid `entryId` or `apiKey`, or to a missing init/listener sequence.

He checks the credential first. The runbook assigns `entryId` to chat, video and ZVA entry points, and `apiKey` to scheduled callback and campaign/tag use cases. Then he checks the sequence: the SDK context should be initialized early, and listeners should be registered on the channel service before actions, ahead of starting or fetching the channel UI.